The Flourish MCP Server, listed in the Claude marketplace as Flourish Financial, connects Flourish client data with Claude for financial advisors. It exposes nine tools, each with a name that begins with `flourish_`:

```
flourish_get_me
flourish_get_pending_invitations
flourish_get_rates
flourish_get_user
flourish_invite_user
flourish_list_users
flourish_search_users_by_email
flourish_search_users_by_id
flourish_search_users_by_name
```

Four of the names start with `flourish_get_`, three with `flourish_search_users_by_`, and one each with `flourish_invite_` and `flourish_list_`.